**Using analytics to judge a rollout under CMEK**

*Leadership wants to know whether Claude Code and Cowork are catching on. Our organization has CMEK. Are the code-change and skill figures from the Claude Enterprise Analytics API good evidence?*

They aren't, in your setup. For organizations that use customer-managed encryption keys (CMEK), Anthropic leaves some details of Claude Code and Cowork use out of its usage analytics in order to protect your data. The code-change numbers and the skill numbers can therefore be zero or lower than actual use, and you should not use them to measure how much either product is used.

Connector numbers can be low too. A small value in any of these areas might reflect omitted detail, so it doesn't show that adoption is weak.